Uncertainty about where an agent's tools belong has a default answer in Claude Managed Agents (beta): let Anthropic run the sandbox, the isolated workspace where commands execute. This choice is called a cloud environment. It is also the advice for people new to the product, and the "Get started with Claude Managed Agents" quickstart follows it. Only one requirement justifies departing from the default, namely that tools have to execute on infrastructure under your control. In that case, use a self-hosted sandbox.